# Questions and answers: moving a single-plugin repository into Claude for Government

**Who adds the plugin, and where?**
Tenant administrators and organization owners add it in the admin portal under **Settings > Config**. The **Plugins** card there handles plugins and skills, and a separate **Connectors** card handles connectors.

**The repository is one plugin, but it has its own marketplace file. Can it be uploaded as it is?**
A marketplace file lists plugins, and in this layout its entry would point at the archive root, `./`. Claude for Government does not support that entry, and it adds nothing. Remove the marketplace file and upload the repository as one plugin.

**Which folders does the package use?**
It uses a fixed set, all lowercase and case-sensitive.

| Folder | Contents |
|---|---|
| `.claude-plugin/` | The manifest `plugin.json` and an optional `icon.png` |
| `skills/` | `.md`, `.txt`, `.json`, `.yaml`, `.yml`, `.csv` |
| `commands/` | `.md` |
| `agents/` | `.md` |
| `hooks/` | `.json` |
| `monitors/` | `.json` |

**Do `README.md` and `LICENSE` have to be deleted?**
No. The root can hold files such as `README.md`, `LICENSE` and `CONNECTORS.md`.

**What about a folder the team created, such as `notes/`?**
Folders of your own are allowed, and so are extra files at the root, provided they are text files in the same formats that `skills/` takes. A `notes/glossary.csv` is accepted. A `notes/build.sh` is not, because any other file type, anywhere in the package, is rejected.